**`log_keys` changes and the two verifier strategies**

`log_keys`, the key array of the Access Transparency transparency log (beta, Compliance API), can gain a key that Anthropic adds beside the current signer. Such a key is listed after it starts signing. A verifier stays current in one of two ways. It can request `GET /v1/compliance/transparency_log/keys` on every run. Or it can hold the key set locally and call that endpoint again upon meeting a checkpoint signature whose `key_hash`, the 4-byte key selector, is absent from its copy.